**Three calls of 4096 tokens at most**

An application that wants whole answers from the Claude Messages API without an open-ended number of requests can allow three tries of 4096 output tokens each, quit early once a reply ends for a reason other than `max_tokens`, and hand back the concatenated text. In Python, that is the `get_complete_response` pattern with its default `max_attempts=3`. It is unsuited to requests that turn on Resumable Messages (beta), where resuming the turn is the right path.

```python
def get_complete_response(client, prompt, max_attempts=3):
    messages = [{"role": "user", "content": prompt}]
    full_response = ""
    for _ in range(max_attempts):
        response = client.messages.create(
            model="claude-opus-5-6", messages=messages, max_tokens=4096
        )
        full_response += next(
            (block.text for block in response.content if block.type == "text"), ""
        )
        if response.stop_reason != "max_tokens":
            break
        messages = [
            {"role": "user", "content": prompt},
            {"role": "assistant", "content": full_response},
            {"role": "user", "content": "Please continue from where you left off."},
        ]
    return full_response
```